**Python version requirement for `anthropic` 1.x**

Version 1.x of the `anthropic` Python SDK, the client library for the Claude API, requires Python 3.10 or newer. A project coming from 0.x that still declares or tests Python 3.9 has to raise that floor before it can run 1.x. The old floor typically appears as `requires-python = ">=3.9"`, in trove classifiers, as a `3.9` entry in the CI matrix, in tox or nox environments, and in a `python:3.9` base image. Dropping 3.9 is a decision for the project's owner, so the bump is best proposed as its own change.